Scores of 60.7% and 76.0% were the figures Anthropic gave on February 5, 2026 to support its claims about financial analysis. The 60.7% came from Vals AI's Finance Agent, an external benchmark of research on public companies' SEC filings, and marked a 5.47% improvement from Claude Opus 4.5. The 76.0% came from TaxEval, also by Vals AI. Anthropic called both results state-of-the-art, and the model that earned them was Claude Opus 4.6.